Hannah, in-house counsel for a dental network, is preparing a vendor review. An administrator gave her a homemade spreadsheet of Claude Code and Cowork features with check marks, but she needs the list that the contract itself relies on.

The document she should get is the Implementation Guide for HIPAA Entities, published on the Anthropic Trust Center. It holds the contractual list of Eligible Services under Anthropic's Business Associate Agreement (BAA), the agreement covering Anthropic's HIPAA-ready services such as Claude Enterprise plans and the first-party API. The guide is also where to find the full list of eligible and non-eligible API features, since not every API feature is covered.

Hannah can cite the guide's Eligible Services list in her review. She should also note that the BAA covers only the single organization that accepted it.